# Decision guide: change or remove a Managed Agents session budget

A Claude Managed Agents session (beta) that was created with a `budget` can have that spend cap altered through a session update in two ways. Both release work that the budget paused, but only one can be revised later.

| Question | Change the budget | Remove the budget |
|---|---|---|
| What you send | A new `max_list_cost` | `"budget": null` |
| Is the session still capped? | Yes | No |
| Constraint | Must be strictly greater than consumed list cost | One-way |
| Can you set a cap afterward? | Yes, by changing it again | No |

**Choose a change** if you might ever want a ceiling on this session again. The new value may be higher or lower than the present cap. List cost is the session's consumption priced at public list rates, and a cap equal to or below it is refused with the 400 error `budget.max_list_cost must be greater than the session's consumed list cost`.

**Choose removal** only if the session should run uncapped from now on, because a session that has lost its budget cannot receive another. The `session.updated` event that follows shows `budget` as `null`. In Python:

```python
unbudgeted_session = client.beta.sessions.update(session.id, budget=None)
print(unbudgeted_session.budget)  # None
```

The other SDKs and the CLI each spell the null differently:

| Language | Removal syntax |
|---|---|
| TypeScript | `budget: null` |
| Ruby | `budget: nil` |
| Go | `Budget: param.NullStruct[anthropic.BetaManagedAgentsBudgetLimitParam]()` |
| Java | `.budget(Optional.empty())` |
| C# | `Budget = null` |
| PHP | `requestOptions: ['extraBodyParams' => ['budget' => null]]` |
| Rust | `.budget(Nullable::Null)` |
| CLI | `--budget null` |